Wonder's listing in the Claude marketplace describes a workflow with three parts. Users bring their product context onto the Wonder canvas, the design surface that Claude can read and write to. They explore and refine the UI there. They then move approved designs back into production, and according to the listing they can do so without rebuilding those designs.